At ten o'clock Piet, an administrator for a travel company, adjusted which plugin connections are permitted. By half past, agents were reporting that Claude was asking permission again for a fare lookup that had been pre-approved for months.

His policy isn't necessarily wrong. In Claude Desktop on 3P, plugins can bring remote MCP (Model Context Protocol) servers whose tools the administrator governs. After he changes a tool's policy or the plugin server lists (`allowedPluginMcpServers` and `deniedPluginMcpServers`) from the Enterprise Admin Console or a bootstrap server, users can see the approval prompt again until the app restarts. This can happen even for a tool set to `"allow"`, as the fare lookup is.

Piet's first step is to ask the agents to restart Claude Desktop. If prompts continue afterwards, he should review the conditions under which `"allow"` applies.